**Two clocks for one Claude request**

A single task in a Claude application can be timed with two clocks that start together and stop at different moments.

The first clock stops when the task is complete. This is time to last token (TTLT), and it includes every model call and every tool run along the way. An agent that calls Claude, runs a search tool, and calls Claude again to write its answer has one TTLT that spans all three steps.

The second clock stops as soon as the first text or tool call appears. This is time to first output (TTFT), also called time to first visible output. Any thinking comes before that moment, so time spent thinking counts toward TTFT. The metric fits best when a person watches the response stream in.

Which clock deserves attention depends on what the person on the other end is waiting for. Someone who asks a research agent for a comparison of three vendors wants the finished comparison. For a chat or agent of that kind, the whole task's time is usually the wait that matters. Someone reading a streamed chat reply as it arrives is usually waiting for the first visible output, and so is someone who has just spoken to a voice assistant.

Voice narrows the definition. A tool call counts as first output in general, but a tool call isn't speech. If a voice turn opens with a calendar lookup and only then produces a sentence, the wait ends at that sentence. For voice, the clock stops at the first text.